**Q: I figured I'd check my Managed Agents worker's connection using the environment key, since it belongs to that environment. Correct credential?**

No. On the Claude API, the environment key is for the worker to authenticate to its queue. The stats call takes your Claude API key in `ANTHROPIC_API_KEY`, and you make it from your own machine, not the worker host. With the Python SDK:

```python
import anthropic

client = anthropic.Anthropic()
environment_id = "env_..."

stats = client.beta.environments.work.stats(environment_id)
print(f"workers_polling={stats.workers_polling}")
```

A `workers_polling` value of at least 1 confirms that a worker is connected to the self-hosted environment, a beta feature of Claude Managed Agents. A value that stays at 0 calls for troubleshooting. Sessions created while no worker is connected remain queued rather than failing.